Before a quarterly planning meeting, a head of strategy at a health-tech firm needs to set new goals, see how the current ones are going, and decide whether money is going to the right places. Afterward she wants to know whether the work pays off without chasing each team. The Dragonboat plugin for Claude lists two capability areas that match. Under strategy and steering, its listing says teams can create goals and OKRs (objectives and key results), get updates on progress, and analyze and adjust investments. Under outcomes, it says teams can automate outcome tracking and spot opportunities as well as strategic or investment risks. Among the plugin's tools are `create_objective` and `search_objectives`. The plugin requires a Dragonboat account with MCP enabled.